# Self-test: access and scope of Claude usage analytics

Cover the answers and try each question about the Usage and Cost Analytics API, a beta feature of Claude Platform.

**1. Priya has an individual Claude Console account. Can she create an Admin API key today?**
No. She first has to set up an organization on the Organization settings page, `platform.claude.com/settings/organization`.

**2. Her employer is on the claude.ai Team plan. Does that plan provide the Admin API?**
It does not. If the company has a Claude Console organization, the Admin API can be used with that organization.

**3. In a Claude Enterprise organization, who enables access, and in what order?**
The primary owner does, working in claude.ai. The owner switches on the Analytics API and then creates a key with the `read:analytics` scope.

**4. Which Console pages resemble the API's data?**
For Claude Console organizations, the Usage page and the Cost page show similar information. The API makes historical token usage and cost available to code.

**5. Name the ways to attribute spend.**
Spend can be broken down by workspace, API key, model, service tier, and the identity that made each request, meaning a user or a service account.

**6. Your integration is about to ship. What should it say about itself?**
It should set a header of the form `User-Agent: YourApp/1.0.0 (https://yourapp.com)`, so that Anthropic can better understand usage patterns.